A startup's CTO has asked engineers to agree a written approach with Claude before coding, and some of them suspect the extra step only costs time. He needs evidence either way. Anthropic's AI-native SDLC playbook measures its plan mode play, in which Claude Code drafts a plan that is approved and committed as `plan.md`, with data largely found in pull request (PR) metadata.

There are two leading indicators: the share of changes that merge from the first implementation pass, and the time from plan approval to merged PR.

There are also two lagging indicators: rework cycles per change, again taken from PR metadata, and how often the merged diff still matches the committed `plan.md`. The CTO can collect all four for his team's changes and put them in front of the doubters.